**Input tokens in Messages API tool loops**

The Claude Messages API receives the full context again on every request an agent makes. For an agent that uses tools, each request carries the tool definitions, the system prompt, the user's question and every tool result returned so far. All of that content counts as input tokens, and each token is billed, so the cost climbs with every tool call. Two features reduce different parts of the bill. Programmatic tool calling keeps tool results out of what Claude reads, and prompt caching makes repeated content such as tool definitions far cheaper to reread.